**After canceling a batch I want to resubmit only the work that got dropped. How do I tell how many requests were canceled, and which ones?**

Those two answers live in different places in the Claude Message Batches API. For the total, look at `request_counts` on the Message Batch object; its `canceled` field is the number of canceled requests:

```json
"request_counts": {
  "canceled": 10,
  "errored": 30,
  "expired": 10,
  "processing": 100,
  "succeeded": 50
}
```

That figure tells you how many but not which. To identify the specific canceled requests, check the individual results within the batch. Keep in mind that the count can be zero, since a cancellation may cancel nothing if the requests were non-interruptible.